At a chess-training site, an internal proxy rewrites Anthropic access records on their way to storage. It fills in a profile ID where one is missing and swaps others for the site's own player IDs. Records that passed through it no longer check out, and that is the intended behavior of Claude Platform's Access Transparency transparency log (beta).

Each event is hashed as a leaf, and leaf version `0x02` includes the optional field `user_profile_id`. If an optional field is removed from, added to, or changed in a served event, the event fails verification, regardless of which leaf the log actually holds. One condition applies: the failure occurs on any verifier that rebuilds a leaf version containing that field, here `0x02`.

The developer's fix is to verify the event exactly as the Activity Feed served it and to store the site's own IDs somewhere separate.